Thursday morning is blocked out on the calendar of a developer at an e-book publishing service: add the company's own encryption key to Claude Enterprise at nine, upload the formatting guides at ten, and demo search to the editors after lunch. The schedule is too tight.

A customer-managed encryption key (CMEK) takes effect up to a day after it's added to the organization. Chats and project files are indexed for search under the key when they're added or updated after that point. Content added on the same day as the key might be missing from search until it's next updated, so the guides uploaded at ten might not appear in the afternoon demo.

A safer plan adds the key on Thursday, allows a full day, and uploads the guides after that. If some guides have already gone up on Thursday, expect possible gaps until each is updated.